The conversation history in a Python multi-turn chat with Claude gains two entries per turn. `{"role": "user", "content": user_message}` is appended before the API call, and `{"role": "assistant", "content": assistant_message}` is appended after the reply arrives. With both sides retained and resent through the Anthropic SDK, `claude-opus-5-6` can answer "What's my name?" using an earlier "My name is Alice."

```python
messages.append({"role": "user", "content": user_message})
response = client.messages.create(
    model="claude-opus-5-6",
    max_tokens=16000,
    messages=messages,
)
assistant_message = next(
    (b.text for b in response.content if b.type == "text"), ""
)
messages.append({"role": "assistant", "content": assistant_message})
```